Children using a bedtime-story app lose patience when the page stays empty until a whole chapter is done. The developer faked a typing animation, but it can only start after the finished text arrives, which makes the wait even longer.

Event deltas in Claude Managed Agents provide what the animation was imitating. They are live previews of the agent's response text, and they appear on the session event stream while the model is still generating that text. The app listens to the session's event stream and shows the preview text as it comes in, so the opening lines of the chapter are on screen while the later ones are still being written. The fake animation can then be removed.